Before handing a translation agency's glossary agent to the project managers, its developer wants proof that it really reaches the terminology server on the agency's network. She is still in the Claude Console's Create session dialog box, where two vaults of saved credentials are listed and only one is relevant.

The server is connected through an MCP tunnel, a Claude Platform feature in research preview. To finish the Claude Managed Agents session, she removes the unneeded vault under **Credential vaults**. Because one vault remains, she selects the checkbox confirming that she is authorized to use it. Clicking **Create session** makes the Console save the agent and open the session.

The test is a request: she asks the agent to use one of the MCP server's tools, for example to look up a glossary term. A working connection shows a tool call followed by its result.